The QuickDesign skill's UGC video pipeline is a document at `quickdesign/skills/quickdesign/pipelines/ugc-video.md` in the anthropics/claude-plugins-community GitHub repository. It describes how to produce talking-avatar promo videos from several Seedance 2.0 reference-to-video (R2V) segments. The document argues that this method beats legacy chains that pair text-to-speech (TTS) with a separate lipsync step, and it makes the case on five counts: native audio per segment, voice continuity, cost, speed and visual coherence.